**How to Review and Plan Cloud Commitments with the Archera Connector**

The Archera connector, listed in the Claude marketplace on claude.com, gives Claude access to a commitment portfolio (Reserved Instances, Savings Plans and Committed Use Discounts) on AWS, Azure and Google Cloud. Requests are made in plain language, and no dashboard has to be opened. One possible order of work follows.

1. **Start with portfolio health.** Ask for it one cloud at a time. The check covers savings rate, coverage, utilization, expiring commitments and prioritized next actions.
2. **Look at single commitments.** Ask which are active, which are expiring and which are underutilized. Each commitment's daily utilization and the resources it covers are available.
3. **Build and compare plans.** The connector supports four plan types: Recommended, Balanced, High Savings and Agent-Built.
4. **Model renewals and exchanges.** The connector can model both.
5. **Edit the plan, then apply it.**

Twelve of the connector's listed tools have commitment plans in their names:

- `commitment_plans_default`, `commitment_plan_recommended` and `commitment_plan_template_details`
- `commitment_plan_details`, `commitment_plan_line_items` and `commitment_plan_comparison`
- `commitment_plan_covered_resources`, `commitment_plan_covered_resources_attributes` and `commitment_plan_covered_resources_summary`
- `commitment_plan_renewal_commitments`
- `copy_commitment_plan` and `apply_commitment_plan`